**Converting 1M tokens to words**

On the tokenizer that Claude models currently use, first introduced with Claude Opus 4.7, 1M tokens corresponds to roughly 555k words. Measured in Unicode characters, the same amount is about 2.5M. Models that predate this tokenizer packed more into the same count, at about 750k words per 1M tokens. These approximations apply when sizing input for a model on the current tokenizer, such as Claude Haiku 5.5 with its 1M token context window.